**Q: We only turned on prompt capture for Cowork monitoring, yet Claude's replies are arriving in our collector too. I thought those were separate switches?**

That is the default behavior. Content capture is the setting that determines what content Cowork's OpenTelemetry events carry in addition to metadata. By default, model response text is captured in two cases: when content capture includes `assistantResponses`, and whenever user prompts are captured. Capturing prompts therefore brings the replies along even without `assistantResponses`. The text lands in the `response` attribute of the `assistant_response` event, which needs Claude desktop app version 1.17377 or later. With model response capture disabled, that attribute holds the literal string `<REDACTED>`. Cowork monitoring is available on Team and Enterprise plans.